After two days of chasing odd behavior in the machines that run her organization's coding sessions, Aiko, an infrastructure lead at a logistics firm, believes she has found a defect in the product. She wants to know who should hear about it.

Her fleet is a Claude Code self-hosted environment: Claude Code cloud sessions running on runners that her team deploys inside its own network. The feature is in public beta on Team and Enterprise plans. Issues with self-hosted environments are reported by contacting the organization's Anthropic account team, so that is where Aiko sends her findings. If she wants guided diagnosis first, she can run `claude self-hosted-runner doctor` on the runner host, which starts an interactive Claude Code session with the runner's logs and state attached.